Mode B of the `tres-rollup-review` skill, in the TRES Finance plugin for Claude Code, is a standalone review of a rollup rule someone submitted or of existing pending rules. It fetches pending rules with this GraphQL query and produces a per-rule findings summary:

```graphql
query PendingRollupRules {
  subTransactionRollupRule(status: "Pending", limit: 50) {
    totalCount
    results { id name interval startDate endDate status rule createdBy createdAt }
  }
}
```

The status filter is title-case: `"Pending"`, `"Active"` or `"Disabled"`. If `totalCount` is 0, the skill tells Claude to say "No pending rollup requests in this org" and stop.